When one particular officer needs authority to do one particular thing, a board consent should identify that person instead of relying on the general word "officers". Likewise, when the board approves a document, the consent should carry it as an attached exhibit and the resolution should point to it. These two rules, headed "Name the authorized signatories" and "Reference exhibits", are among the resolution drafting notes given to Claude by the corporate-legal `/written-consent` skill in Anthropic's claude-for-legal repository.